Match rules and threshold rules are the two kinds of Cloud SIEM detection rule that Claude can create in a Sumo Logic environment. A match rule is created with `rules___createTemplatedMatchRule` and a threshold rule with `rules___createThresholdRule`, while existing rules are queried with `rules___getRule` and `rules___getRules`. These four tools come from the Sumo Logic plugin in the Claude marketplace.